# Worked example: moving two Claude models to Google Cloud

A team runs Claude Sonnet 4.6 and Claude Haiku 4.5 on the Claude API and plans to deploy both on Google Cloud. There are two offerings to consider, Claude Models on Google Cloud (Anthropic managed) and Claude Models on Google Cloud (Google managed). The question is which model IDs need rewriting.

The starting IDs are:

```text
claude-sonnet-4-6
claude-haiku-4-5-20251001
```

The first uses the dateless format `claude-{name}-{major}[-{minor}]`, which began with the Claude 4.6 generation. The second is from an earlier generation and carries a snapshot date.

**Anthropic-managed offering.** Its ID format agrees with the Claude API for the 4.6 generation and later and for older dated models alike. Neither string has to be reformatted:

```text
claude-sonnet-4-6
claude-haiku-4-5-20251001
```

**Google-managed offering.** Here the newer format still matches the Claude API, so the Sonnet ID carries over. The older model needs one edit, because this offering puts `@` before the date:

```text
claude-sonnet-4-6
claude-haiku-4-5@20251001
```

One teammate asks whether the Sonnet ID should gain a date as well, reasoning that a name without one must be an alias that follows newer versions. It should not. For the 4.6 generation and later, the dateless string is the canonical ID and is itself the snapshot. `claude-sonnet-4-6` resembles the short aliases of Claude 4.5 models, yet it names a single fixed version.